# Decision Guide: How Much State Should an MCP Feature Carry?

SEP-2575, "Make MCP Stateless" (created 2025-06-18), gave the Model Context Protocol (MCP) a "pay as you go" model for complexity and state. Under that model, simple, stateless features are the default, and the overhead of stateful, long-lived connections is introduced only for cases that actually require it. Three principles, ranked in order of preference, guide the model. Work through them from the top and stop at the first one that fits.

**Step 1: Can the request be self-contained?**
If it can, it must be. The first principle is to prioritize statelessness: whenever possible, a request supplies all the information that the server needs to process it, with no reliance on state left over from previous requests.

**Step 2: Is a fully stateless exchange impractical?**
Then the second principle applies, which is to prefer state references. References to the state should be passed in every request.

**Step 3: Does a critical use case remain unsolved?**
The third principle treats statefulness as a last resort. The complexity of stateful logic and long-lived streaming connections should be accepted only when no simpler alternative exists, and only to solve a critical use case.

| Situation | Preferred approach | Rank |
| - | - | - |
| All needed information can travel with the request | Self-contained request | 1 |
| Full statelessness is not practical | References to state in every request | 2 |
| Critical use case with no simpler alternative | Stateful logic or a long-lived streaming connection | 3 |

SEP-2575 is Final and preserved as a historical record. The current MCP specification and its changelog hold the authoritative requirements.